Anticipating a buyer's findings and managing outward information flow is how Anthropic's corporate-legal plugin characterizes sell-side M&A work, as opposed to reviewing documents that come in. On that view, a seller's posture cannot be produced by simply flipping the buy-side approach. Claude is told to point out the difference whenever sell-side is active, under a failure-mode rule in the plugin's cold-start-interview skill, which is part of the claude-for-legal GitHub repository.